**Q: One `hostPattern` regex in our managed `strictKnownMarketplaces` list doesn't compile. Does Claude Code throw out the whole list?**

That depends on the version. Claude Code v2.1.277 or later strips an individual entry that is invalid or can't be enforced, and a `hostPattern` regex that doesn't compile is exactly such an entry. The valid subset of your allowlist stays enforced. If the value of `strictKnownMarketplaces` as a whole is invalid, those versions enforce an empty allowlist, so no marketplace source is admitted until you fix it.

Before v2.1.277, the answer is yes: Claude Code drops the entire key when its value or any entry is invalid, so one bad entry removes the whole setting on those machines.